Seconds of CPU time per design are enough to run developability checks on a de novo miniprotein binder, provided the sequence and a designed or re-predicted complex model are available. The toolset is open: python with biopython, DSSP, and freesasa, for which biotite or prody can be substituted. This is the setup described in `references/developability-checks.md`, part of the Binder Gauntlet skill (`binder-gauntlet`) that Anthropic publishes in its anthropics/life-sciences repository on GitHub.